Seven Claude API tool features have required no beta header since February 17, 2026: the web search tool, programmatic tool calling, the code execution tool, the web fetch tool, the tool search tool, tool use examples and the memory tool. Fine-grained tool streaming reached that state slightly earlier, on February 5, 2026, and it needs no beta header on any model or platform.